An operations dashboard at a fishing-charter marketplace shows certificate renewals and domain renewals. Its builder wants one more panel that lists when each Claude credential will run out, filled in by code and not typed by hand.

Claude Platform's Admin API supplies the data. It reports an `expires_at` value for every Developer API key, the secret used to call Claude. List API Keys returns the value across keys, which suits the panel, and Retrieve API Key returns it for a single key. With those dates the team can rotate a key before it lapses. That matters because an expired key can't be turned back on, and requests made with it return a 401 `authentication_error`.

For a quick look without code, the API keys table in the Claude Console displays each key's expiration as well.